**Craftsmanship in the algorithmic-art Skill**

A skill is a folder of instructions and resources that Claude loads to perform a specialized task. The algorithmic-art skill, kept in Anthropic's anthropics/skills repository on GitHub, guides Claude in making generative art with p5.js, and it sets an explicit standard for the quality of that work.

The skill asks Claude to write algorithms that feel as though a master generative artist arrived at them through countless iterations. Each parameter should be tuned with care, and each pattern should appear for a reason. The skill's name for the target is "controlled chaos" refined through deep expertise, which it sets apart from random noise.

Five criteria make that standard concrete:

- **Balance** means complexity without visual noise and order without rigidity.
- **Color Harmony** means thoughtful palettes rather than random RGB values.
- **Composition** means that visual hierarchy and flow survive even where randomness is at work.
- **Performance** means smooth execution, optimized for real time when the piece is animated.
- **Reproducibility** means that the same seed, the number that initializes the randomness, always yields identical output.

Two deliverables carry the work. The first is an Algorithmic Philosophy, written as markdown or text, that explains the generative aesthetic. The second is one self-contained HTML artifact of interactive generative art, which Claude builds from the file `templates/viewer.html` instead of starting from scratch.

A shared template does not mean repeated artworks. The skill states that every artwork should have its own parameters and its own algorithm. The template's fixed parts are there to keep the user experience consistent, and everything outside them expresses the particular vision.